Sofia teaches a coding bootcamp and is demonstrating a terminal client. The server she connects to sends lines such as "Writing report..." while its tool works, and she wants those lines printed for the class as they come in.

A logging callback handles this in a Model Context Protocol (MCP) client written with the Python MCP SDK. It is an async function that receives a `LoggingMessageNotificationParams` object, and the log message is held in that object's `data` attribute:

```python
async def logging_callback(params: LoggingMessageNotificationParams):
    print(params.data)
```

Sofia registers the function when she creates the session, with `ClientSession(read, write, logging_callback=logging_callback)`. Messages that the server's tool sends through `context.info()` then reach her callback and appear in the terminal.